Leila's video-editing studio keeps its plugin in the same repository as years of sample footage. When she tries to list it in the Claude plugin directory, validation ends with **Repository too large to validate** and no report.

The developer portal stops validating unless all of these hold:

- the repository is under 50 MiB as GitHub archives it
- it is under 256 MiB unpacked
- it has fewer than 10,000 files and folders
- every file in the plugin folder (the one containing `.claude-plugin/plugin.json`) is under 5 MiB

Leila moves the footage out of the repository and validates again. Passing these limits isn't the end of the size rules: tighter limits on the plugin folder hold a version for an Anthropic reviewer, including 256 KiB for any file that isn't an image or font and a maximum of 512 files.